**I'm new here. I signed in to our company's Claude apps gateway from the Claude Code terminal this morning, and now Claude Desktop wants a login too. Is something broken?**

Nothing is broken. A developer who uses both the CLI and Claude Desktop signs in to each one separately. The Claude apps gateway is the self-hosted service your company runs between Claude clients and its model provider. When Claude Desktop is connected to it, you go through the same browser single sign-on step with the gateway's identity provider that you completed for the CLI, and the app then fetches its configuration from the gateway. Model access in Claude Desktop follows the same per-group rules as the CLI.